**I'm matching on `stop_reason.type` to detect when my interrupt landed. Which value marks an interrupted turn?**

No value is reserved for that. In Claude Managed Agents (beta), when a `user.interrupt` ends a turn, the resulting `session.status_idle` event reports `end_turn` as its `stop_reason.type`. A turn that the agent finishes by itself reports `end_turn` too, so the stop reason alone can't separate the two cases.

Other signals show that the interrupt was applied. The `user.interrupt` event appears on the stream at that point, and its `processed_at` timestamp is null only until the agent applies it.